**Q: Does LetsFG do anything once the booking is made, say if my flight gets delayed?**

Yes. LetsFG, the flight and hotel booking plugin in the Claude marketplace, lists three things that it does after a booking. It tracks delays and cancellations, it sends you rebooking options, and it checks your compensation. So the service, as LetsFG describes it, continues past the point where its booking agent buys the ticket and sends the confirmation. The listing says LetsFG checks compensation; it gives no amounts and does not spell out the conditions under which a traveller would qualify.